# Reviewing the AWS policy for Claude Code's self-hosted Agent Proxy

When a secrets file entry sets `identity: aws_credentials`, the self-hosted Agent Proxy signs Claude Code sessions' requests as its own AWS identity. By default, sessions can then make the calls that identity has permission for on the entry's hosts, so the policy should hold only what those calls need. Here is a review of a first draft.

**Draft item: attach `AdministratorAccess` while testing.** Rejected. The identity should have no administrator-level policies and no CloudFormation actions.

**Draft item: allow `iam:PassRole` on every role.** Rejected. This permission must not cover the proxy's role, the orchestrator's role, or a role able to read the proxy's secrets or the disk of a proxy, runner, or orchestrator. The identity also shouldn't assume those roles or modify code that runs under them.

**Draft item: let sessions manage VMs in the runners' account.** Rejected. Managing VMs, deploying code, and running code are off limits in every account that has the proxy, its identity, its secrets, a runner, or the orchestrator.

**Draft item: allow object ACL changes.** Rejected. The same goes for setting resource policies, sharing resources, exporting data, and changing or bypassing S3 Object Lock retention and legal hold settings.

**Draft item: add a read-only Amazon ECR policy.** Needs trimming. Read-only policies for ECR, AWS CodeArtifact, and Amazon S3 can include calls that hand back a token, and that token is usable outside the proxy until it expires, for as long as 12 hours. Leave these calls out unless sessions need them. The proxy's `credentials` type of block for dangerous cloud calls covers the token calls of ECR, CodeArtifact, S3 Access Grants, and S3 Express, but blocks are off by default and best effort.